Members who have Claude Desktop and the Claude in Chrome browser extension installed can launch a task from the desktop app and have it work in the browser. An admin of a Team or Enterprise organization who wants to prevent that can shut off the whole extension. Doing so takes an Owner account: after signing in to Claude, the owner toggles the extension off. The toggle is found under Organization settings > Claude in Chrome, whose address is claude.ai/admin-settings/browser-extension.